**Decision guide: does MCP Tunnels fit, and which deployment method should you use?**

**Does the feature match your need?** Choose MCP Tunnels when Claude has to reach MCP servers running in your private network and you do not want to open inbound ports or expose those services to the internet. The feature is in private beta and relies on Cloudflare's Tunnel service.

**Which method suits your infrastructure?**

- *A Kubernetes cluster:* deploy with Helm, the option recommended for most customers. It automates tunnel provisioning and certificate renewal and keeps credentials as Secrets.
- *A single host or VM:* deploy with Docker Compose, on a machine that has Docker and Docker Compose.

Either way you start from a reference deployment, and adapting it to your organization's security requirements is your job.

**Do you have the other prerequisites?** You need one or more MCP servers in the private network that the MCP Gateway (Anthropic's routing component, which you deploy) can reach. You also need an Anthropic API token for the Tunnels API, generated at claude.ai → Organization Settings → Connectors → Tunnels API. Setup uses it to provision the tunnel and register your CA (certificate authority) certificate. The gateway does not need it at runtime, so revoke it when setup is finished.

**Can your network allow the outbound traffic?**

| From | To | Purpose |
|---|---|---|
| Setup (one-time) | api.anthropic.com:443 | Tunnel provisioning |
| cloudflared (Cloudflare's tunnel agent) | Cloudflare edge, port 7844 TCP/UDP (198.41.192.0/19, 2606:4700:a0::/44) | Tunnel connection |
| MCP Gateway | Your MCP servers | Upstream traffic |

Cloudflare's tunnel firewall documentation holds the authoritative IP list. With Helm, enabling the chart's `networkPolicy` value enforces this egress restriction.